The "Webhook Best Practices" list in the Zoom plugin's Team Chat webhook guide has five entries for servers that receive Zoom's webhook POST requests. The plugin is partner-built and sits in Anthropic's knowledge-work-plugins repository. In order, the practices are to always verify signatures, respond quickly, handle all events gracefully, log webhook activity, and use environment variables, the last meaning that the secret token is read from the environment instead of being hardcoded.